A developer building an invoice reconciliation tool uses a shell script to launch a container for each agent job. The script forwards `$ANTHROPIC_WORK_SECRET`, yet the worker inside the container receives an empty value.

The tool uses Claude Managed Agents in a self-hosted environment, and the script is spawned by the CLI command `ant beta:worker poll --on-work`. That command does not set `ANTHROPIC_WORK_SECRET` for the spawned script. The secret is the per-session credential that the in-container worker runs on, and it arrives in the work-item JSON on the script's stdin.

The fix is to extract it with `jq`:

```bash
work_json=$(cat)
secret=$(printf '%s' "$work_json" | jq -r '.secret // empty')
```

The script then passes that value into the container as `ANTHROPIC_WORK_SECRET`. It belongs only in the sandbox serving that session and must never be logged, so the script should not echo the JSON either.